Customers keep emailing Ravi's team about being locked out, even though he published an article titled with the engineers' term for the problem. The article opens with several paragraphs of background, and searches for it come up empty.

Two knowledge base writing practices in the `/kb-article` skill address this. The skill is part of the customer-support plugin in Anthropic's knowledge-work-plugins repository. It says to write for the customer "who is frustrated and searching for an answer," being clear, direct and helpful. It also says every article should be findable through search using the words a customer would type.

The skill's keyword advice gives a matching example: write "can't log in" rather than "authentication failure". Ravi can retitle the article in his customers' words and cut the preamble so that an annoyed reader reaches the fix quickly.